**Ignored entries and the Default option under `availableModelsMatch: "exact"`**

`availableModelsMatch` with the value `"exact"` affects how Claude Code reads `availableModels`, its list of selectable models, beyond version matching. Claude Code ignores the entries `best`, `opusplan` and `default` in that list. The Default model option is limited to the listed models whenever the list names at least one model or family. The key works only in managed settings and requires Claude Code v2.1.283 or later.

```json
{
  "availableModels": ["claude-opus-5", "claude-sonnet-5"],
  "availableModelsMatch": "exact"
}
```